# Worked example: hooks for a multi-agent TypeScript project

A team runs parallel coding tasks with the TypeScript Claude Agent SDK and maps each requirement to a hook event. A hook is a callback that runs when its event occurs.

| Requirement | Event | When it fires |
| - | - | - |
| See parallel tasks spawn | `SubagentStart` | A subagent initializes |
| Combine parallel results | `SubagentStop` | A subagent completes |
| Enforce task names | `TaskCreated` | The `TaskCreate` tool creates a task |
| Require passing tests before closing | `TaskCompleted` | A task is marked completed |
| Reassign work or notify | `TeammateIdle` | A teammate becomes idle |

The subagent events also exist in Python. The task and teammate events are TypeScript-only.

Registration happens in the `hooks` field of the `options` object given to `query()`. Keys are event names, and values are arrays of matchers, each with an optional pattern and its callbacks. The Python SDK uses a dictionary on `ClaudeAgentOptions` for the same purpose. The team starts with a logging callback:

```typescript
import { query, HookCallback } from "@anthropic-ai/claude-agent-sdk";

const myCallback: HookCallback = async (input, toolUseID, { signal }) => {
  console.log(input);
  return {};
};

for await (const message of query({
  prompt: "Your prompt",
  options: {
    hooks: {
      PreToolUse: [{ matcher: "Bash", hooks: [myCallback] }],
      SubagentStart: [{ hooks: [myCallback] }],
      SubagentStop: [{ hooks: [myCallback] }],
      TaskCreated: [{ hooks: [myCallback] }],
      TaskCompleted: [{ hooks: [myCallback] }],
      TeammateIdle: [{ hooks: [myCallback] }]
    }
  }
})) {
  console.log(message);
}
```

The team leaves the TypeScript-only `WorktreeCreate` event out for now. When Claude Code needs a worktree, that hook creates it instead of git and returns the path in `hookSpecificOutput.worktreePath`, which a logger can't do. Its partner `WorktreeRemove`, also TypeScript-only, handles cleanup when a hook-created worktree is being removed.